Priya owns a small design studio and keeps everything in Notion. Her partner prefers Canva. When their contractor tax list is ready, each wonders whether it can arrive in their tool of choice, and whether an older page might be replaced.

Anthropic's small-business plugin covers this in its tax-season-organizer skill. If the stored output preference is docx, md, notion or canva, Claude is told to deliver the same content in that form:

- docx or md: a DOCX or markdown file.
- notion: a Notion page created via the connector, in a named destination, never overwriting.
- canva: a Canva Doc created via the Canva connector, as a new design each run, named with the date, with tables turned into lists.

If Notion or Canva is not connected, the skill falls back to the visual artifact, an HTML page in the house style, and Claude must say that the missing connection is the reason.